Environment variables and on-disk profiles have no say in authentication when code supplies the credential itself. That holds for Claude API clients in TypeScript `@anthropic-ai/sdk` v1 and in Python `anthropic` v2, where it carries over from v1. For example, a shell may export `ANTHROPIC_API_KEY` while the program passes a token:

```typescript
const client = new Anthropic({ authToken });
```

The token in `authToken` is used alone, and the exported key isn't picked up as an additional credential.